**How to rebuild an Office agents session from your collector (Claude.ai sign-in)**

These steps apply to a Claude Enterprise organization whose Office agents send traces to a custom OpenTelemetry collector and whose users sign in with a Claude account. Amazon Bedrock, Google Vertex AI and gateway deployments have no `user.email` or `user.account_uuid` on their spans and no upload spans.

1. Narrow the spans to one person with `user.email` or `user.account_uuid`, and to one session with `session.id`.
2. Sort the `agent.query` spans by start timestamp. Each of these root spans is a single user turn.
3. Read `user.message` for the prompt and `document.url` for the file that was being worked on.
4. List the turn's `agent.tool_execution` spans in timestamp order. There is one per tool call, nested under an `agent.stream` span, and they are the main evidence of what the model did to the document. `tool.input` shows what was attempted, `tool.output` shows the result, and `tool.accept_decision` tells you whether the user explicitly approved.
5. Check for clipped text. `tool.input` and `tool.output` hold serialized user-generated content, and each keeps only the first 4000 characters. `tool.output_chars` reports the full length of the output, so a value above 4000 means that the stored output is incomplete.
6. Add any attachments from the turn's `file.upload` spans. `file.upload.filename` is the original name (user-generated content), `file.upload.size_bytes` and `file.upload.mime_type` describe the file, `file.upload.file_id` is its Anthropic Files API identifier, and `file.upload.success` is a boolean.

The assistant's response text isn't part of the emitted span data, so it won't appear in the rebuilt record.